**Turning a disabled MCP server back on**

When a project's `disabledMcpServers` list includes an MCP (Model Context Protocol) server, that server is switched off for the project in Claude Code. Re-enabling happens in the panel that opens when you type `/mcp` within a session. You can recognize the situation by the status shown for the server, which `claude mcp get <name>` prints without making a connection:

```
⊘ Disabled for this project (re-enable via /mcp)
```